Querying payment data and statuses, and reviewing one's own payment operations, are the investigative tasks described on a plugin page in the Claude marketplace on claude.com. The account lookups offered on that page apply to the user's Production account, with read-only access. The plugin in question is Checkout.com, whose integration the page calls the Checkout.com MCP.